**Q: So, funny thing: my long Claude Agent SDK job died overnight after doing lots of work, and the last result says it cost $0. Did I get lucky?**

No, the tokens consumed before the failure still count, and the zero is most likely a side effect of a crash. When the Claude Code process crashes, the call ends in one of two ways: no final result arrives at all, or an `error_during_execution` result arrives whose `usage`, `total_cost_usd`, and `modelUsage` may all be zeroed.

Recover what you can from messages that arrived before the crash. The result of the previous turn is the first place to look, and summing usage on assistant messages is the fallback. When tracking cost, skip a zeroed result so that it doesn't overwrite an earlier total.